**Q: We've already deployed the Claude for Microsoft 365 add-in, so Claude Desktop can read our SharePoint and Outlook now, right?**

No, those are two separate things. In Claude for Government, reaching Microsoft 365 content from Claude Desktop requires the **Microsoft 365** connector, which is distinct from the Claude for Microsoft 365 add-in. The connector lets members reach your agency's content in SharePoint, OneDrive, Outlook, and Teams. It remains off until an administrator enters a **Tenant ID** and a **Client ID** for it on the **Config** page of the admin portal, under **Integrations**. After that, each member signs in with their own Microsoft account.